**Salesforce's Headless Toolkit App and Claude Desktop**

The Headless Toolkit App is where a Salesforce admin registers Claude Desktop as an agent when connecting it to a Salesforce org. The registration must describe an agent that runs on each user's local machine, not one that runs on a provider's server. Its **Redirect URL** field takes this value:

```
http://localhost:53280/callback
```

Preparing the org also includes activating the **Salesforce** MCP server. Salesforce's Set Up Your Org guide covers the registration, and its Activate MCP Servers guide covers the activation.